**Decision guide: four questions drawn from ABC Legal's agent practice**

ABC Legal, a U.S.-based legal document delivery company, runs its agents on Claude Managed Agents. These questions restate the practices that Anthropic's August 17, 2026 customer story attributes to the company and its CTO, Brandon Fuller.

**Does the task deserve an agent at all?** Fuller holds that not every task does. The cost is real, so each team has to think in terms of value over cost, choose tractable problems that genuinely save time or create automation, and be willing to say that a given task is not worth an agent.

**Will anyone grade the output?** If not, the agent works alone, as most of ABC Legal's fleet does: these are single-task runners. An agent that collects graded feedback gets the three-role architecture of Initial Agent, Harvester and Tuner, which are separate agents on different schedules sharing one workspace, environment and credential vault.

**May it act on its own yet?** Most agents start by recommending, through an accept-or-reject banner in the job or a Slack post that people answer in the thread. The responses form a labeled dataset that feeds the harvester and tuner loop and supports evals and benchmarks across frontier models. Automation mode comes once the agent proves as good as or better than the humans on that specific task, and the same measurement framework keeps watching for changes in performance. In Fuller's words, "Every agent earns trust before it acts alone. It doesn't start there."

**Is it paying for itself?** ABC Legal tracks an efficiency ratio, meaning the value delivered measured against the cost to run. A new agent running a larger model often starts underwater, then follows a J-curve to positive as the team writes evals, adopts cheaper and faster models, and trims tokens.